**Can I assume progress updates max out at two sentences? I'm picking a database column size.**

Don't size anything on that assumption. On supported models such as Claude Mythos 5.1, a progress update (beta) is a `thinking` block before a tool call, and its visible text summarizes the note that Claude wrote. The summary is normally a sentence or two, but code shouldn't depend on its length.

The text you see is also not all there is. When you send the block back in a later Claude API request, Claude gets the full note rather than the summary. If your database feeds the conversation history, keep the block itself, which includes its own `signature`, and not only the displayed string.